An infrastructure lead, Henrik, wants his proxy to send calls for one heavy tool to a dedicated pool of servers and reads of certain files to another. Knowing the method alone is not enough; he needs to know which tool, file or prompt each request targets.

The `Mcp-Name` header from Model Context Protocol (MCP) proposal SEP-2243, created 2026-02-04, carries that target. On Streamable HTTP POSTs it mirrors either `params.name` or `params.uri` from the JSON-RPC body. It is required on three request types: `tools/call`, `resources/read` and `prompts/get`. For tool calls and prompt fetches it holds the name, and for resource reads it holds the URI. Henrik can write proxy rules on `Mcp-Name` alongside `Mcp-Method` without parsing bodies. Since SEP-2243 is preserved as a Final historical record, the current MCP specification governs the exact requirements.